**The background time limit in Claude Code cloud sessions**

The background time limit is the point at which Claude Code stops a command that it moved to the background. In an Anthropic-hosted cloud session, a command that reaches its timeout can be moved to the background and can keep running until that limit. Setting the environment variable `BASH_DEFAULT_TIMEOUT_MS` above `1800000` milliseconds lengthens the background limit as well as the default wait for foreground commands.